**Q: Syntax for the matter workspace command in commercial-legal?**

In the commercial-legal plugin from Anthropic's claude-for-legal repository, the `matter-workspace` skill is invoked as `/commercial-legal:matter-workspace`. Its argument pattern is:

```
<new | list | switch | close | none> [slug]
```

The first word picks the action, and the optional slug is the short name that identifies a matter. The skill tells Claude to dispatch on the first token of `$ARGUMENTS`, so the subcommand has to come first. For example, this call selects the `switch` action for the matter named `zenith-renewal`:

```
/commercial-legal:matter-workspace switch zenith-renewal
```

The subcommands `new`, `switch` and `close` take a slug, while `list` and `none` are written without one.